**How to connect Customer.io to Claude and make a first request**

1. Find the Customer.io connector in the Claude marketplace and choose "Add to Claude."

2. Create a Customer.io account if you need one. People who are new to Customer.io can create the account while they connect.

3. Sign in with OAuth. Your Customer.io password never passes through Claude.

4. Decide what the connection covers. While connecting, you choose the accounts, the workspaces, and the permission scopes.

5. Send a first request. The connector's listing suggests four prompts to try. Two of them ask for analysis:
   - "Analyze last month's welcome automation performance."
   - "Why did deliveries drop this week?"

   The other two ask Claude to make something:
   - "Build a segment of users inactive for 90 days."
   - "Draft a re-engagement email and QA it."

6. Read the confirmation before anything changes. According to the listing, Claude names the account and workspace it is about to change before any write or delete, and then waits for your yes. The server adds its own check by refusing a call whose names don't match.

7. Preview a write if you want to see it first. The listing says that writes can be previewed with a dry run before they are made.